A sailing-route planner on Claude Mythos 5.2 lets skippers close the app and resume days later. Its storage layer discards reasoning entries that contain no text, then reconstructs the conversation from database rows. Resumed sessions get rejected, although nobody edits prompts or tools.

Two less obvious causes of prefix check failures are present: skipping thinking blocks whose text is empty, and rebuilding a saved conversation. Claude Mythos 5.2 has preserved thinking, so its check fails if a thinking block between others was left out or moved, or if `system`, `tools`, or an earlier message changed after Claude produced a block. Each cause has a fix of its own.

The append-only habits apply here: send assistant turns back exactly as the API returned them, empty thinking blocks included, and reuse the conversation's one copy of `system` and `tools`. Having an agent check the code helps find the cause.